Model and platform decide which web search class a Java application adds to a Claude API request. On Vertex, on a Foundry deployment hosted on Azure, or with a model older than Claude 4.6, the choice is `WebSearchTool20250305`. Outside those cases, Claude 4.6 and later models, among them Fable and Mythos, use the variant with dynamic filtering. The Java SDK names that variant `WebSearchTool20260318`, imported from `com.anthropic.models.messages`, and web search needs no beta endpoint.